A volunteer who maintains a community choir's iPhone app is documenting its settings for the next maintainer. He wants to mark each setting as mandatory or not, and he hesitates over the code that people type to enter a rehearsal call.

In the partner-built Zoom plugin from Anthropic's anthropics/knowledge-work-plugins repository, the iOS Meeting SDK reference assigns the meeting passcode to `ZOOM_MEETING_PASSWORD`. Its requirement is listed as "Conditional". That differs from `ZOOM_SDK_KEY`, `ZOOM_SDK_SECRET` and `ZOOM_ROLE`, which are listed as "Yes", so he records the passcode as conditionally required.

For the question of where the value comes from, the reference gives two options: the Zoom invite details or the Meetings API. His note tells the next maintainer to read the passcode from the rehearsal's invite details, or to get it from the Meetings API.